Anthropic released Claude Opus 4.7 on April 16, 2026, and the model now carries the legacy label. Requests on the Claude API can still select it with the model ID `claude-opus-4-7`, because legacy does not mean withdrawn. The current Opus model is Claude Opus 5.6, and Anthropic suggests that developers who use Claude Opus 4.7 consider migrating to it. A migration guide for Claude Opus 5.6 explains what changes when moving from Claude Opus 4.7.